"Does Claude use my team members' location?" is an Anthropic Privacy Center article whose scope is Anthropic's commercial products, with Claude for Work and the Anthropic API named as examples. It does not apply to consumer products. Claude Free, Pro and Max are handled in a separate article, and that separate article also covers cases where an account on one of those consumer plans uses Claude Code.